Which Claude API change deserves the first afternoon of cost work? The one that divided a research agent's cost by 4.8 to 7.2 and removed 83% to 86% from a small triage agent's cost in Anthropic's tests, all while speeding up responses and leaving quality intact. That change is prompt caching. The triage agent's bill then fell another 21% to 26%, with no effect on latency, through a follow-up lever named input trimming.